Claude Science (beta) in Claude includes redesigned viewers for figures, proteins, molecules, and genome tracks, which are used on a computer. Clicking part of a figure lets the user ask about it or change it. To send someone a link to a result, open a figure, table, or protein structure and select **Share**. On Team and Enterprise, an admin may need to turn on some features, and some aren't available to every organization.